Claude Models on Google Cloud (Anthropic managed) controls workspace access through IAM roles, and a role applies to every workspace in the Google Cloud project. As a result, creating several workspaces inside one project places no limit on who can read, use or manage their resources. Files uploaded through the Files API are among those resources. Anyone planning to separate tenants by workspace on this platform should study its access rules before relying on that design.